# Briefing: The On-Call Kit and Its Test-Fixture Threads

**What the kit does.** The On-Call Kit, published by Anthropic on GitHub as `anthropics/oncall-kit`, places Claude in a team's incident channel. According to its README, Claude investigates when an alert fires and posts a first-pass diagnosis with a link behind every claim. A human decides what to do, after which Claude watches the fix land and writes down what was learned. The kit supplies playbooks, templates and a guided setup that drafts those playbooks from the team's own incident history.

**Where the sample incidents are.** Invented incident threads are kept under `test-fixtures/corpus/threads/`. One of them, `INC-2041.md`, opens with this heading:

```
# INC-2041 — 2026-07-03 (FICTIONAL — test fixture)
```

A reader who comes across the file should take the label at its word: the thread is test material and does not record a real outage.

**What such a thread looks like.** INC-2041 is written to resemble a chat in an incident channel, and it passes through five stages: alert, investigation, root cause, fix and resolution. A bot announces that `deploy-error-rate` is firing. A responder named Priya Shah rules out a flaky canary and compares the release with the one before it. She concludes that errors spiked after the release and that the canary missed them because its sample was too small, then rolls back and closes the incident once metrics return to baseline.

**Status of the repository.** The README carries the notice "Reference implementation. Not maintained and not accepting contributions."